A developer of a spreadsheet copilot writes a test for whether reasoning survives a history summary. To mix things up, he generates the conversation on one Claude model and sends the final request to another. No error comes back, and he reads that as success.

The missing error tells him little. A model that cannot read a thinking block drops it without raising an error. A test of kept thinking after compaction (the Claude API's beta summarization, header `compact-2026-09-04`) therefore has to use a model that runs the prefix check, and use it at every step: the conversation, the compaction request and the follow-up. The prefix check compares returned thinking with the conversation that produced it.

Claude Fable 5.1 is the first model that checks sent-back thinking this way. One Python constant keeps all calls aligned:

```python
MODEL = "claude-fable-5-1"
```

Each `client.beta.messages.create` call then passes `model=MODEL`.